A developer may read through the Claude API's per-model token rates, discount rules and payment options and still have something to ask about pricing. Email is the channel for that follow-up. Such additional pricing questions go to support@anthropic.com. For the most current pricing information, the page at claude.com/pricing is the place to look.